To further boost filer confidence, three companies worked closely together: Intuit, Anthropic and Amazon Web Services. The route they used was Amazon Bedrock, through which Intuit accessed Claude and integrated it into its own AI financial assistant. According to Anthropic's case study of Intuit, the assistant that received this integration is called Intuit Assist for TurboTax.